Connectors link Claude to outside tools, and once a tool is connected Claude considers it when responding, so requests can be made in plain language. For project management (Asana, Linear, Jira): "What are my highest priority tasks due this week?" For communication (Slack, Gmail): "Find the email thread where we discussed the vendor contract." For documentation (Notion, Google Drive, Confluence): "Search our documentation for our brand voice guidelines." For business tools (Stripe, PayPal, HubSpot): "Show me revenue trends for the past quarter."